"Make me an Owner so I can use more models," a policy writer asks the person who runs her organization in Claude for Government. The promotion wouldn't give her what she wants.

In a Claude for Government organization, two separate settings describe each member. The role decides what the member can manage. The seat tier decides which models the member can use and how much. Model access comes from the seat tier, never from the role.

The owner leaves her role alone, reviews the available tiers on the **Tiers** page, and picks a suitable one from her **Seat tier** dropdown on **Users** in the admin view. If directory groups set tiers through directory sync (SCIM), the owner changes the group in the identity provider instead, because a tier set by hand can be overwritten.